A marathon organizer's app generates personal race-day plans for thousands of runners over several days. The content team keeps polishing the assistant's prompt meanwhile, and the developer wants the last runner's plan produced under the same configuration as the first.

Claude Managed Agents stores the configuration as a versioned agent, and a session can be pinned to one version. In the Python SDK, pass an object whose `version` is an integer:

```python
session = client.beta.sessions.create(
    agent={"type": "agent", "id": agent.id, "version": agent.version},
    environment_id=environment_id,
)
```

`agents.create()` and `agents.update()` both return `version`, so the developer stores that number beside the agent ID and reuses it for the whole batch. The string shorthand behaves differently:

```python
session = client.beta.sessions.create(
    agent=agent.id,
    environment_id=environment_id,
)
```

It uses the agent's latest version at session creation, so later runners would pick up the prompt edits.